# Notice Kind and Notice Action Compared

Anthropic's beta Compliance API uses two similarly named types for review notices, which are Anthropic's notices to organizations. The two types answer different questions.

| | `BetaComplianceReviewNoticeKind` | `BetaComplianceReviewNoticeAction` |
|---|---|---|
| What it describes | The kind of a review notice | The action that an `action_taken` notice reports |
| Documented variants | Four | Three |
| New types can appear | Yes | Yes |

**Kind.** A notice's kind is one of `BetaComplianceReviewNoticeKindResponseRequested`, `BetaComplianceReviewNoticeKindWarning`, `BetaComplianceReviewNoticeKindQuestion` or `BetaComplianceReviewNoticeKindActionTaken`.

**Action.** The action type is narrower in scope, because it is tied to `action_taken` notices. Its variants are `BetaComplianceReviewWarningLetterAction`, `BetaComplianceReviewOrganizationBannedAction` and `BetaComplianceReviewOtherAction`.

One pair of names is easy to mix up. `BetaComplianceReviewNoticeKindWarning` belongs to the kind type, while `BetaComplianceReviewWarningLetterAction` belongs to the action type. The first classifies a notice, and the second is something that an `action_taken` notice reports.

Both types carry the same caution in Anthropic's documentation. More types can be added, and callers are told to accept a type that they don't know. The advice holds separately for each type, so a client needs to tolerate an unfamiliar kind as well as an unfamiliar action.

To look at one particular notice, a caller uses the Get Review Notice endpoint, which reads a single review notice identified by its `notice_id`:

```
GET /v1/compliance/review/notices/{notice_id}
```